**Q: I use `fallbacks` on my Messages calls and assumed my Claude Managed Agents sessions would get the same automatic retry after a refusal. Do they?**

No. Server-side fallback, the beta (`server-side-fallback-2026-07-01`) in which the Claude API retries a refused request on another model within the same call, exists only on the Messages API. Managed Agents is outside its scope, so the feature won't reroute a refused turn there to a second model. If your product uses both surfaces, plan for two paths: Messages API requests on supported models can set `fallbacks` and let the API retry, while a refused Managed Agents turn has to be handled separately.